**Q: Something is acting strange in Claude Code and I suspect one of my mods. How can I switch off just one, or all of them for a little while?**

For a single mod, run `/plugin`, open the **Installed** tab, and disable or uninstall the mod's plugin there. A mod is a plugin whose event handlers run inside Claude Code, so it's turned off through its plugin.

To stop every mod you installed for one session only, start Claude Code with the `--safe-mode` flag:

```bash
claude --safe-mode
```

Be aware that `--safe-mode` also disables your other customizations, so mods aren't the only thing missing in that session. To turn mods back on, undo the same change you made.